# Design note: choice fields in MCP elicitation forms

Form mode elicitation in the Model Context Protocol (MCP), as of the 2026-07-28 specification, lets a server collect structured answers from a user through the client. The server describes the answer in `requestedSchema`, and that schema is deliberately narrow. It must be a flat object whose properties are strings, numbers, booleans or enums. Complex nesting, arrays other than multi-select enums, and other advanced JSON Schema features are excluded on purpose to simplify the client user experience.

An enum offers a fixed set of options, and it has four shapes:

| Selection | Titles | `type` | Where options go |
| - | - | - | - |
| Single | No | `"string"` | `enum` |
| Single | Yes | `"string"` | `oneOf` with `const` and `title` |
| Multiple | No | `"array"` | `items` with `"type": "string"` and `enum` |
| Multiple | Yes | `"array"` | `items.anyOf` with `const` and `title` |

A titled single-select property:

```json
{
  "type": "string",
  "oneOf": [
    { "const": "#FF0000", "title": "Red" },
    { "const": "#0000FF", "title": "Blue" }
  ],
  "default": "#FF0000"
}
```

An untitled multi-select property, bounded by `minItems` and `maxItems`:

```json
{
  "type": "array",
  "minItems": 1,
  "maxItems": 2,
  "items": { "type": "string", "enum": ["Red", "Green", "Blue"] },
  "default": ["Red", "Green"]
}
```

Every property type, enums included, accepts an optional `default` as a starting point. For a multi-select enum the default is an array. Clients that support defaults SHOULD pre-populate the form with them.